**Q: Before I tell my agents about the BoldTrail plugin for Claude, what can't it do?**

The plugin's Claude marketplace listing names four things as not available: deleting contacts, bulk messaging, property listing search and BoldTrail account settings. Three of these sit next to features that the plugin does have. It can add and update contacts but not delete them, it can text or email a contact but not message in bulk, and it can manage a contact's property search alerts but not search listings. The listing also notes that scheduling texts and emails is not currently supported; they are sent immediately, pending the user's review and approval.